# Which October 2026 Claude Code changes apply to your provider?

Claude Code can reach models through the Anthropic API or through Bedrock, Vertex or Foundry. Some changes in versions 2.1.310 and 2.1.311 were tied to that choice. Find your setup below.

**You use Bedrock, Vertex or Foundry.**
- Version 2.1.310 (October 23, 2026) added the Monitor tool and plugin monitors on all three.
- It came with a restriction: long foreground sleeps became blocked on these providers too.
- The reworded "Connection dropped" API error from 2.1.311 did not reach you, since these three providers were left unchanged.

**You have telemetry or nonessential traffic disabled.**
- Version 2.1.310 gave these setups the same pair of changes. The Monitor tool and plugin monitors became available, and long foreground sleeps were blocked.

**You use the Anthropic API.**
- Version 2.1.311 (October 26, 2026) improved the "Connection dropped" error so that it says where to look first. If a proxy or gateway is in use, the message points there. Otherwise it points to the VPN or firewall.

**You run long shell commands.**
- Version 2.1.311 improved the result of a shell command that reaches its timeout. It began including the output so far and a statement that the command is still running in the background. A slow build that hits the timeout has therefore not ended, and starting it again would launch a second copy.

| Change | Version | Applies to |
|---|---|---|
| Monitor tool, plugin monitors, long foreground sleeps blocked | 2.1.310 | Bedrock, Vertex, Foundry; telemetry or nonessential traffic disabled |
| "Connection dropped" guidance | 2.1.311 | Anthropic API only |